A game studio's IT engineer, Dana, regenerates the Claude Code policy file with a nightly script. She would prefer that the policy be worked out each time Claude Code launches.

The `policyHelper` key fits. It names an executable in an MDM policy or managed settings file, and Claude Code runs that executable at startup to compute managed settings, the settings an organization deploys to every developer's machine.

Dana needs to plan for how much the output replaces. When the managed source that Claude Code selects configures a helper, and the helper emits a `managedSettings` object, that object becomes the only managed settings for the session. This covers even the keys Claude Code otherwise reads from every admin source, apart from a few keys. She can confirm the helper supplied the policy when `/status` in a terminal shows `Enterprise managed settings` with `(helper)`.